`betas: ["context-management-2025-06-27"]` is the line that enables context editing on a Claude API message request made with the Anthropic TypeScript SDK. Context editing is a beta feature, so the request is created through the client's `beta` property, with `client.beta.messages.create()`. The usual `model`, `max_tokens` and `messages` fields appear alongside it, as in this call to `claude-opus-5-6`:

```typescript
const client = new Anthropic();
const response = await client.beta.messages.create({
  model: "claude-opus-5-6",
  max_tokens: 1024,
  messages: [{ role: "user", content: "Hello, Claude" }],
  betas: ["context-management-2025-06-27"]
});
```